**I've always controlled Claude's reasoning by setting `budget_tokens`. Is that still the way to do it on Claude Opus 4.6?**

That approach is deprecated on Claude Opus 4.6. Setting `budget_tokens` by hand is called extended thinking, the manual mode from earlier Claude models. What Claude Opus 4.6 supports in its place is adaptive thinking, where the model itself decides how much to think. You steer that decision with the effort parameter instead of supplying a token budget, and on the Claude API effort defaults to `high` for Claude Opus 4.6.

For new code on this model, build on adaptive thinking and effort. Doing so also matches the current Opus model, Claude Opus 5.6, where adaptive thinking is always on.